Joining a Zoom meeting from embeddable components in a web page takes a client, an awaited `init` call and an awaited `join` call. The `init` call receives `zoomAppRoot`, set to a DOM element, and `language: 'en-US'`. The `join` call receives `sdkKey`, `signature`, `meetingNumber`, `userName` and `password`.

```javascript
import ZoomMtgEmbedded from '@zoom/meetingsdk/embedded';

const client = ZoomMtgEmbedded.createClient();

await client.init({
  zoomAppRoot: document.getElementById('meetingSDKElement'),
  language: 'en-US',
});

await client.join({
  sdkKey: SDK_KEY,
  signature: signature,
  meetingNumber: meetingNumber,
  userName: 'User',
  password: password,
});
```

The Zoom plugin for Claude presents this as the Component View quick start for the Zoom Meeting SDK for Web.